**Remembering a user who comes back**

For a Claude Managed Agent to remember someone on a return visit, start a fresh session and point it at the memory store used before. The store is a set of text files that outlives a session (public beta; the API may change). With the Anthropic Python SDK, call `client.beta.sessions.create` again and list the earlier session's `memory_resource`, the dictionary of type `memory_store` that names the store's ID, under `resources`.

```python
session_two = client.beta.sessions.create(
    agent={"type": "agent", "id": agent.id, "version": agent.version},
    environment_id=environment.id,
    resources=[memory_resource],
)
```